An online shop is choosing between two Claude API prompts for product descriptions. Its eval shows a second model both versions side by side and asks which is better, always with the old prompt's text first and the new prompt's text second.

This setup is a pairwise comparison by an LLM judge, and a fixed order exposes it to position bias, where the slot an answer occupies influences the verdict. With the old prompt permanently in slot A, the developer cannot separate the effect of the prompt from the effect of the slot.

Claude Platform's eval guidance offers two remedies. One is to randomise the A/B order for each case, so either description may come first for any product. The other is to score both orders and average the two results. The shop can adopt either before trusting the comparison.